**Q: Some of these product manuals ramble on forever. Surely the litigation-legal `/claim-chart` skill can tidy the evidence quotes into a short paraphrase to keep the chart readable?**

A: It isn't supposed to. In a patent claim chart, the `/claim-chart` skill in Anthropic's litigation-legal plugin instructs Claude to quote evidence verbatim: "Character-for-character. No paraphrase." A long passage can be shortened, but only in a controlled way. Claude is told to cut at sentence boundaries and to mark the elision, so that any omitted text is visible in the quote. Verbatim quoting is the second of the five actions in Step 3, the mapping step, and it applies to accused-product material and prior art alike.